The logs of an insurance-claims triage app show the same error for two very different customers. One changed his mind halfway through agreeing to pay for Claude usage. The other insists that she was never offered anything to choose.

Both outcomes produce `access_denied` in Linked billing, a beta feature of Claude Platform OAuth. Clicking **Cancel** on the approval page makes no connection, and the app gets `access_denied` when the browser returns. A person without the Admin or Billing role in any Claude organization that is eligible to link sees no organization offered, and the app receives the same error if they go back to it. The error has other causes too. The developer's message should therefore avoid "you canceled" and instead mention both a retry and the Admin or Billing requirement.